Dynamic workflows (beta) in self-hosted Claude Managed Agents let an agent write a script that starts many agents, and the feature is on by default. Leave it on if your organization accepts agent-written code running outside a sandbox. Three situations call for an adjustment: you need to limit what a single task can spend on model requests, you have background work that must be stopped, or you don't allow code that an agent wrote to run unsandboxed.